**Working on a Google Doc that has several tabs**

When a Google Doc is split into tabs, Claude can rewrite text in any of them, since the content of every tab is readable and editable. Adding a new tab, giving a tab another name, or reordering the tabs is work you do yourself. This division is a current limitation of the Claude for Google Workspace beta in Google Docs.